# Questions and Answers for MCP Server Authors Adopting Tasks

**What exactly is a task?**
In the MCP Tasks extension, a task is a durable state machine attached to a request. It records the execution state of that request so that a client can poll it and retrieve the result at a later point.

**Who assigns the task ID?**
The server generates it, and the ID uniquely identifies the task.

**Which document governs the behavior?**
SEP-2663, created on 2026-04-27, defined the extension and reached Final status. It stands as a historical record of the accepted design. Changes made after finalization appear in the current MCP specification, which is authoritative.

**Where does a server announce support?**
The announcement goes in the capabilities returned from `server/discover`:

```jsonc
{
  "result": {
    // Other response parameters...
    "capabilities": {
      "extensions": {
        "io.modelcontextprotocol/tasks": {}
      }
    }
  }
}
```

**Must a server keep tasks forever?**
No. Each `Task` object has a `ttlMs` field, a time-to-live in integer milliseconds measured from creation. Once it elapses, the server may discard the task. Setting `ttlMs` to `null` means unlimited.

**Is the TTL fixed when the task is created?**
It is not. The value of `ttlMs` MAY change over the lifetime of the task.

**How can a server explain what a task is doing?**
The optional `statusMessage` field carries context for whichever status applies, for instance a progress description during `working` or an account of what went wrong for `failed`. Server authors should bear in mind that the message MAY be exposed to the end user or the model.